Broken application code and an agent that acts wrongly are both debugging problems, and one of Anthropic's tracing partners describes itself around exactly that pair. It accepts OpenTelemetry traces of Claude Messages API requests, tool uses and Managed Agents sessions, which are end-to-end records of each request, delivered by way of OTLP (OpenTelemetry Protocol). That partner is Sentry, one of 19 named platforms for traces from the Claude API and the Anthropic SDK.